A mathematician is building a research assistant to attack an open conjecture. A single run may take as long as it needs, and token spend is not a concern for this project. She wants to see the most that Claude Fable 5.2 can do.

This is one of the rare fits for `max` effort. Effort sets how much the model thinks and how many tokens it uses. On Claude Fable 5.2, `max` serves two purposes: measuring the model's ceiling, and handling the uncommon task where time and tokens don't matter. Open-ended problems such as scientific discovery and mathematics are its most reasonable use.

She sets `effort` to `max` for the conjecture runs and plans for the cost, since turns are slow and use many more tokens than at `xhigh`. Routine work in the same tool, like tidying her notes, does not meet those conditions and belongs at a lower level.